At a training company, an operations engineer called Leila is extending an internal tool. Until now it only made calls to Zoom, but it will soon receive event notifications from Zoom too, and she wants to check the signature on each incoming message.

The key for this is `ZOOM_WEBHOOK_SECRET`. The REST API environment variables reference in the Zoom plugin, found in Anthropic's knowledge-work-plugins repository, says it is used for signature validation of webhook events, the event messages that an integration receives from Zoom. Its requirement is conditional: it is needed only if the integration is receiving events, which explains why Leila's tool ran without it before.

She gets the value from Zoom Marketplace -> Event Subscriptions -> Secret Token and adds it to the tool's `.env` file as `ZOOM_WEBHOOK_SECRET`.